`created_at` and `ended_at` are both timestamps on a Message Batch, but only `created_at` decides how long results can be downloaded. Once 29 days have passed since creation, the Message Batches API no longer offers them, however late processing ended. When a batch behaves unexpectedly, verify that it is younger than 29 days and also confirm that it has not been canceled.